**Q: If I click between quantity breaks on the comparison page, does anything get recorded or sent? And what happens to the old comparison when it's revised?**

Nothing is recorded or sent. The `supplier-quote-request` skill in Claude for Manufacturing puts it as "Looking is not choosing." Viewing an option, switching a quantity break on a page, or saying which option to discuss next sends nothing, places nothing and records no selection. Clarification drafts stay unsent, below the comparison and recommendation. As for revisions, the skill requires that a revised comparison keep the earlier one recoverable, and a revision never overwrites a decision that has been recorded.